**Is `str_replace` matching fuzzy?**

*I figured Claude's text editor tool does approximate matching, and that the API checks the match before the call reaches me. Do I need any checks?*

You do, and the matching is not approximate. The `str_replace` command of the text editor tool (`str_replace_based_edit_tool`) requires an exact match for the text to be replaced, which Claude supplies in `old_str`. The tool is client-side, so the check belongs to your application.

Before writing anything, confirm that the old text occurs exactly once in the file. One match means you can swap in `new_str`. With zero matches or several, return an appropriate error message in the `tool_result` with `"is_error": true`, for example "Error: No match found for replacement. Please check your text and try again."